A consultant is building one Cowork plugin for several clients, some of whom chat in Slack and others in Microsoft Teams. His skills mention kinds of tools rather than brands, and he needs a place to explain that. The create-cowork-plugin skill in Anthropic's knowledge-work-plugins repository calls for `CONNECTORS.md` at the plugin root, created when the plugin references external tools by category rather than by specific product.

Its template explains that plugin files use `~~category` as a placeholder for whatever tool the user connects in that category. It describes plugins as tool-agnostic, meaning they describe workflows in terms of categories. It ends with a four-column table:

```markdown
| Category | Placeholder | Included servers | Other options |
| --- | --- | --- | --- |
| Chat | `~~chat` | Slack | Microsoft Teams, Discord |
| Project tracker | `~~project tracker` | Linear | Asana, Jira, Monday |
```